**After a restart, can my app ask Claude which batches exist?**

*My Java worker crashed and its in-memory state is gone. I thought `retrieve` with a known ID was the only way to read a Message Batch.*

There is a list call too. In the Claude Java SDK, `client.messages().batches().list()` lists Message Batches, and chaining `.autoPager()` gives you something to loop over with `forEach`. Each item is a batch whose fields you can read, such as `b.id()`:

```java
client.messages().batches().list().autoPager()
    .forEach(b -> System.out.println(b.id()));
```

With the IDs recovered, the worker can go back to polling a batch through `client.messages().batches().retrieve(...)` or stop one through `client.messages().batches().cancel(...)`, passing the batch ID to either method.